**`max_tokens`, `server_timeout` and `pause_turn` without a token**

`max_tokens`, `server_timeout` and `pause_turn` are the stops at which Resumable Messages (Claude API beta, header `resumption-2026-10-08`) can pause a turn and return a resumption token, the value that a later request uses to continue. A token isn't certain at any of them. When `stop_details` holds no token of type `available`, the client can't resume. It then applies the handling defined for that `stop_reason`, the same way it does when a response stops at `tool_use`, `refusal` or `model_context_window_exceeded`.